No local Node.js installation and no npx are needed to use Upstash's documentation lookup plugin from the Claude marketplace. Its MCP server is hosted remotely and is reached at https://mcp.context7.com/mcp. When asked, the user authenticates with the service, which, like the plugin, is called Context7.